Two things go back to their earlier state once the first sync of a replacement MCP tunnel succeeds on a reused Argo CD Application in Claude Enterprise. One is automated sync. The other is a value that you should have noted before changing it for the install, so that you know what to restore. That value is `setup.skip`, and during this first install after the compromise it's set as `setup.skip: false`.